**Can I just approve all the timesheet flags at once to save time?**

The plan-payroll skill in Anthropic's Small Business plugin is designed against that. During the payroll step, the payroll-prep skill walks through each anomaly separately, such as a missing punch on one worker's timesheet. The instructions make this a gate and tell Claude not to collapse the flags into a single "looks good?" question. The reason given is that each flag is a person's pay, so expect to review them one at a time.